Noor codes on a small laptop with her terminal squeezed into half the screen. Her bar at the bottom of Claude Code lists the model, directory, branch and cost, filling almost the whole width. When a message from Claude Code arrives, it shows up one row lower instead of at the right edge, where her teammate with a wide monitor sees it.

This is expected behavior for the status line, the bar that prints the output of the script in her `statusLine` setting. Outside fullscreen rendering, Claude Code shows notifications on the same row as the status line. When a notification doesn't fit beside the status line, it moves to a row below.

To leave more room on the row, Noor can shorten what her script prints. Short output helps anyway, because the bar has limited width and long output may get truncated or wrap awkwardly.